**Dropped thinking blocks: billed or free? Claude Fable 5.2, `drop_block` on.**

The dropped blocks are not billed, but dropping them can still cost you. `drop_block` is the opt-in behavior of the Claude API's preserved-thinking check: when a replayed `thinking` block no longer matches the system prompt, tools and earlier messages that produced it, the API drops the block instead of returning a 400 error. Claude Fable 5.2 then re-creates the reasoning it can no longer read, and that can increase output tokens. When you estimate the cost of leaving `drop_block` on, include that possible rise in output rather than counting only the unbilled blocks.